For a conference-planning tool, a main agent hands venue research and speaker bios to other agents. The developer has live text working for the main agent and wonders whether the helpers need a different option or a different set of values.

They do not. In a multiagent session of Claude Managed Agents (beta, header `managed-agents-2026-04-01`), each session thread has an event stream of its own, and that stream accepts the same `event_deltas[]` query parameter as the session-level stream. The allowed values are identical: `agent.message` and `agent.thinking`. Any other value returns a 400 error.

```text
GET /v1/sessions/{session_id}/threads/{thread_id}/stream?event_deltas%5B%5D=agent.message
```

The brackets are percent-encoded here as `%5B%5D`, and the parameter repeats once per event type. Opting in is per connection, so each thread stream the tool opens must include it. `agent.thinking` produces only an `event_start`, with no deltas.